The MCP server's audience and scope checks are what stop a token issued to an agent that lacks a role, when Keycloak accepts workload authorization grants from a self-hosted Claude Managed Agents deployment. Keycloak still gives that agent a token despite the missing role. Nothing but those two checks blocks it, so the realm setup includes having the MCP server's owner set up the server.